A security consultant confirmed a real bug in an open-source tool, but an AI model spotted it first and drafted most of the write-up. She has heard that many maintainers ignore anything that looks machine-written and is tempted to say nothing about it.

Anthropic advises the opposite. In "Preparing your security program for AI-accelerated offense", it says to disclose AI involvement upfront: if a model found the bug or drafted the vulnerability report, the reporter should say so in the first line. Anthropic's reasoning is that maintainers will find out anyway, and concealing it costs more credibility than disclosing it. The consultant opens her report with a sentence stating that a model found the issue and helped draft the text, then sends it under her own name, having verified it herself.